A maintenance planner at a bottling plant gets a call that the filler is down, and she wants to know what to gather before asking Claude for a diagnosis that will reach tomorrow's report.

The `breakdown-to-next-report` skill in Anthropic's Claude for Manufacturing plugin lists four inputs:

- **The breakdown event**, from a user report or a maintenance work order. It arrives by conversation, a CMMS (maintenance management system) connector or a maintenance export, and captures asset, time down, symptom and fault codes.
- **The sensor window around the failure**, as a CSV from a historian export, scheduled or on demand.
- **Technician photos**, as images uploaded or taken from M365.
- **Everything else** that its two member skills, `breakdown-diagnosis` and `daily-production-report`, read.

The sensor file helps but is not essential, because the skill also runs with no sensor data.